Marta runs operations at a mid-sized logistics firm, and every week she writes messages to colleagues that have to follow the layouts her company prefers. She wants Claude to help draft them in those house formats and wonders whether Anthropic has published anything built for that job.

It has. The internal-comms skill lives in Anthropic's GitHub repository anthropics/skills, in the file `skills/internal-comms/SKILL.md`. A skill, in the repository's terms, is a folder of instructions, scripts and resources that Claude loads dynamically to do better on a specialized task. This one describes itself as "A set of resources to help me write all kinds of internal communications, using the formats that my company likes to use." That matches Marta's need: writing aimed at people inside the company, shaped to the company's own formats.